**Q: Before I promise my team anything, what does the research summary from the clinical-trial-protocol-skill contain?**

The summary follows a template with seven sections. In the clinical-trial-protocol-skill of Anthropic's anthropics/life-sciences repository, the document is titled "Clinical Research Summary: [Intervention Name]" and is organized as:

1. Intervention Overview
2. Similar Clinical Trials
3. FDA Regulatory Pathway
4. FDA Guidance Documents
5. Study Design Recommendations
6. Key Insights and Recommendations
7. Next Steps

Intervention Overview covers the type (device or drug), the indication (target condition or disease), a brief description and the mechanism of action. Similar Clinical Trials lists the top 5-10 similar trials, each with its NCT ID, title, phase, status and key findings.